An engineering manager asks how anyone can tell that the nightly review agent remembers yesterday's pass and isn't starting from nothing. Comparing two reports by eye doesn't settle it. The Claude Cookbook's scheduled repository reviewer (Claude Agent SDK, Python) checks the resumed follow-up against the first run and prints a `RESUME-LINK` line with three proof fields.

`same_session` is true when the two runs' session ids match, which shows that the resume itself worked. `prior_review_id_echoed` is true when the `previous_review_id` in the follow-up's structured reply equals the first review's id. `recalled_findings` counts how many of run 1's finding ids came back in `previous_finding_ids`. The recorded run's line ended like this:

```
same_session=True prior_review_id_echoed=True recalled_findings=2/2
```

When all three hold, the reviewer answered from the review it had already done.